A designer who wants to test an early concept with something people can click, made from the components the team actually uses, can have it built in Claude Cowork. The result is an HTML prototype with working navigation between screens, drawn from the real design system library rather than invented UI. The estimated time for this design use case, according to Claude Academy, is around 15 minutes.